Priya runs a small recipe-planning web app, and many visitors abandon the registration form before they finish choosing a password. A lot of her users mention that they already use Claude every day, and she wonders whether that existing account could get them through her front door.

The feature that fits is Sign in with Claude. It lets a developer allow people to both sign up for and sign in to a third-party app with their Claude account, so it covers first-time registration as well as return visits. Priya sets it up by creating an OAuth app in the Claude Console, which requires the Admin role in a Console organization, and by adding a sign-in button to her login page. Signing in with Claude is in beta, and she should factor that status into her launch plan.